**`validate_repository`: request bodies refused with `400`**

`POST /v1/organizations/plugin_marketplaces/validate_repository` (Plugins API, Claude Enterprise only) checks a public GitHub marketplace repository. It answers `400` when the body is not a JSON object or includes a field besides `repository_url` and `ref`. It also answers `400` when `repository_url` is missing, runs past 2,048 characters, carries credentials, or departs from `https://github.com/{owner}/{repo}`. A `.git` suffix is accepted. Another host, a longer path such as `/tree/main`, or a port other than 443 or 80 is not. A well-formed body:

```json
{
  "repository_url": "https://github.com/example-org/claude-plugins.git",
  "ref": "release-candidate"
}
```